**Iterate-on number**

An iterate-on number is the headline score from hill-climbing a Claude-powered app on an eval that has no held-out set, which happens with small sets and cross-case metrics such as ranking. It can guide the next change, but it is not a number to publish. The report labels each round's score as directional. An improvement counts as real signal when it holds across reps, the repeated runs of each prompt.